`resultType` is the discriminator that lets multi round-trip requests (MRTR) and tasks compose in SEP-2663, the Model Context Protocol (MCP) Tasks Extension proposal created 2026-04-27. Each response is typed independently, with values such as `"input_required"` and `"task"`, and the client switches behavior on whichever value arrives. It keeps no state between the two modes and does not know in advance that the server will create a task. The proposal is Final and kept as a historical record; the current MCP specification is authoritative.